**Porting a traced streaming client to PHP and Rust. What's the counterpart of `messages.stream()` that gets Claude's response onto the span?**

In content mode, where the Anthropic SDK includes prompts and responses in its OpenTelemetry spans, a stream's `anthropic.messages.create` span holds the model response only when you read the stream with `messages.stream()` or the name that a language uses in its place:

| SDK | Method |
| --- | --- |
| PHP | `messages->createStream()` |
| Rust | `create_stream(params).accumulate()` |
| C# | `Messages.CreateStreaming()` |
| Java | `messages().createStreaming()` |
| Go | `Messages.NewStreaming()` |

Note the `.accumulate()` in the Rust form. Content mode has to be switched on first, for example with `ANTHROPIC_OPEN_TELEMETRY_TRACES_CONTENT_MODE=content`, because the default is `metadata_only`.